**Q: Does Ramp cap how many tokens each engineer can burn, or mandate a particular AI tool? And how do they get engineers to go fix bottlenecks on their own?**

Ramp prefers to do neither. When Boris Cherny of Anthropic asked in an Office Hours conversation how Ramp empowers engineers to find and break down bottlenecks, CTO Rahul Sengottuvelu credited much of it to company culture: a culture of experimentation, where building something that didn't pan out is okay. He said Ramp had given all its engineers free access to all the tools. The company does not really like to impose a token budget or a tool budget, he said, or to tell people they should use one thing or another. In his view, this makes it a lot easier to speak the same language.